**Client developer tools for MCP debugging**

Client developer tools are the logs and connection state that most Model Context Protocol (MCP) clients expose to developers. They form one of three debugging aids in the MCP ecosystem, next to the MCP Inspector (an interactive testing UI) and server logging. Claude Desktop is one example of a client that provides them. For any other client, that client's own documentation is the place to look up what it exposes.